Copying the habit from one list to another tripped up the developer of a bus timetable assistant. On the agent's `web_fetch` entry, a domain also covers its subdomains, so the developer assumed the cloud environment's host list worked alike and entered just `example.com`.

In Claude Managed Agents (beta header `managed-agents-2026-04-01`), the lists match differently. An entry in an environment's `allowed_hosts`, which applies to the web tools under `limited` networking, matches one exact host unless it begins with `*.`. For a tool entry of `docs.example.com` in `allowed_domains`:

| `allowed_hosts` | Covers `docs.example.com`? |
| --- | --- |
| `["example.com"]` | No |
| `["docs.example.com"]` | Yes |
| `["*.example.com"]` | Yes |

The first row has a consequence: creating a session fails with a 400 error while an enabled web tool's allowed entry lies outside `allowed_hosts`. Naming the exact host or using the wildcard form resolves it.